**Q: I've got a memory store. How do I put a memory in it and list what's there with the Anthropic Python SDK? I assume listing gives back the same object type as creating.**

Memories are nested under their store, at the beta resource `client.beta.memory_stores.memories`, and the two types are not the same. `create(memory_store_id, **params)` sends POST /v1/memory_stores/{memory_store_id}/memories and returns a `BetaManagedAgentsMemory`. `list(memory_store_id, **params)` sends GET on that same path and returns `SyncPageCursor[BetaManagedAgentsMemoryListItem]`. The listed entries therefore have the type `BetaManagedAgentsMemoryListItem`, which matters for your type hints. The store's ID is the first argument in both calls.

```python
# client is your Anthropic Python SDK client
memory = client.beta.memory_stores.memories.create(memory_store_id, **params)
items = client.beta.memory_stores.memories.list(memory_store_id, **params)
```